SEP-2149 (MCP Group Governance and Charter Template, created 2025-01-15) attached a consequence to its charter deadline for existing Model Context Protocol groups. A Working Group or Interest Group that existed at acceptance and did not produce a charter within 8 weeks of that acceptance would be considered inactive and subject to retirement. A charter is the document in which a group records its mission, scope, leadership and work.